An unset `prefix_mismatch_behavior` on a Message Batches item leads to one of two outcomes when thinking blocks fail the prefix check, meaning the content before them differs from what they recorded. The Claude API drops the invalid blocks, or, on some models, it can let them through. The field's full path is `thinking.block_binding.prefix_mismatch_behavior`, and it concerns Claude models with preserved thinking. Because the outcome depends on the model, batch code that omits the field can't assume that invalid blocks are always removed.